Daniel builds a mobile game and often asks Claude Code to try the same feature several ways from one starting conversation. His problem is bookkeeping: the copies he makes are all labeled after the same opening request, so he can't tell which attempt was which.

The command he is using, `/branch`, runs inside a Claude Code session. It copies the conversation so far, switches him into the copy, and leaves the original untouched. The command accepts an optional name. Without one, Claude Code takes the new branch's name from the conversation's first prompt, which explains the look-alike labels.

Giving each attempt its own name fixes that:

```text
/branch try-streaming-approach
```

The text after `/branch` becomes the name of the new session. Each branch has its own session ID and shows up as a separate row in the session picker that `/resume` opens.